**Install and launch commands for Claude Code?**

Anthropic's article "Build responsive web layouts", dated October 10, 2025, gave two commands. The first installs Claude Code through npm:

```
npm install -g @anthropic-ai/claude-code
```

The second launches it and is run inside the project:

```
claude
```

The article described Claude Code as a command-line tool requiring npm installation and API access. After installation, it said, the developer describes the layout issues at hand, and Claude Code scans the stylesheets, identifies viewport-specific problems and implements targeted fixes directly in the files.